**Already know session budgets. Is there a different object to learn for scheduled deployments?**

It's the same shape. In Claude Managed Agents (beta), a scheduled deployment accepts `budget` at creation or in a later update. With the Python SDK:

```python
client.beta.deployments.update(
    deployment.id,
    budget={
        "type": "limit",
        "max_list_cost": {"amount": "2000", "currency": "USD"},
    },
)
```

The `amount` is in cents, so `"2000"` is $20, and it caps each run individually.

Timing is the part to watch. An update affects only runs that start after it. A session that is already running holds on to the cap it began with. To adjust that one, change the budget through the session itself.